Client authentication settings in a Claude Platform OAuth (beta) app include a subject pattern and claim conditions. They matter because `auth.claude.com` accepts, as a client assertion, any JWT from the app's identity provider that matches both. A broad pattern therefore admits more JWTs than a narrow one. Tightening the subject pattern and the claim conditions in those settings reduces which of the provider's JWTs can authenticate as the app.